# Decision guide: where to use 1M context for long documents

This guide reflects availability on the day Anthropic announced that the 1M-token context window was generally available for Claude Opus 4.6 and Claude Sonnet 4.6.

**If you need the 1M window itself,** four routes were listed: the Claude Platform natively, Amazon Bedrock, Google Cloud's Vertex AI, and Microsoft Foundry.

**If you need many images or PDF pages in one request,** check a shorter list. The media limit rose sixfold, from 100 to as many as 600 images or PDF pages per request. Anthropic named three places for the expanded limit: the Claude Platform natively, Microsoft Foundry, and Vertex AI. Amazon Bedrock appeared in the list for 1M context but not in the list for the higher media limit.

**If you work in Claude Code,** plan and model both matter. Max, Ultra, Team, and Enterprise users on Opus 4.6 default to 1M context automatically, something that previously required extra usage. Anthropic said the result is fewer compactions, in which a session's context is shrunk, and more of the conversation preserved.

**If your documents are legal ones,** two customer accounts quoted by Anthropic show the scale involved. Eve said it defaults to 1M context because plaintiff attorneys' hardest problems demand it, such as cross-referencing a 400-page deposition transcript or surfacing key connections across an entire case file. Another customer said an in-house lawyer can bring five turns of a 100-page partnership agreement into one session and see the full arc of a negotiation.